Two engineers at a streaming-hardware maker paired on the same bug with Claude Code, yet the team's transcript browser shows only one of their conversations. The first was signed in with a Claude Enterprise account, and the second ran Claude Code through Amazon Bedrock. That difference explains the gap. On Claude Platform, capture of local sessions (those on users' machines) is tied to the Compliance API being enabled for the organization and applies while users are signed in with their Claude Enterprise account. The session endpoints do not return Claude Code sessions authenticated with a Claude Console Developer API key, or run through a third-party cloud platform such as Amazon Bedrock, Claude Models on Google Cloud (Google managed), or Microsoft Foundry. For the browser to show future work, the second engineer signs in with the Enterprise account.